# Worked example: predicting prompts in a sandboxed Claude Code session

A developer runs Claude Code with Bash sandboxing, in which the operating system confines the file writes and network access of Claude's shell commands. Auto-allow is on, so most sandboxed Bash commands are approved with no prompt. She wants the same sandbox behavior in every repository, so her sandbox settings are in `~/.claude/settings.json`, the file that applies across projects. Her permission rules include the ask rule `Bash(git push *)`.

During one task, Claude proposes these commands:

```bash
npm test
FOO=bar npm test
git push origin main
```

**`npm test`** matches none of her rules and begins with the program name. It is the ordinary kind of sandboxed Bash command that auto-allow generally approves.

**`FOO=bar npm test`** runs the same tests with a variable assignment in front. Commands that set a variable first are an exception to auto-allow, so Claude Code can ask her about this one or block it.

**`git push origin main`** matches `Bash(git push *)`. Auto-allow doesn't cancel an ask rule, so she can still get a prompt. A matching Bash deny rule could likewise block a command inside the sandbox.

Later, Claude wants to clean up with a top-level `rm`. If its target is a path that Claude Code recognizes as critical, the command can be prompted or blocked despite auto-allow, and a top-level `rmdir` on such a path is treated the same way.